A custom cabinet maker keeps each kitchen's specifications in a spreadsheet, and its supplier's order form is a PDF with 50 fields to update. The developer automating the transfer wonders what could go wrong if Claude simply copies everything across.

With an Agent Skill (instructions in `SKILL.md`, bundled with scripts) that has no validation step, four kinds of error are possible on a job like this. Claude might:

* reference fields that don't exist in the PDF
* create values that conflict with one another
* miss fields that are required
* apply updates incorrectly

The "plan-validate-execute" pattern addresses this. The Skill tells Claude to write its intended updates to a `changes.json` file, run a validation script on that file, and only then modify the PDF and verify the outcome. Problems found by the script get fixed in the plan, before the order form changes.